Menu-planning software for restaurant chains runs on Claude, and its founder has encoded years of kitchen costing know-how in the instructions it sends. One chain offers to store the safety data from its traffic in its own cloud account. The founder doesn't want the chain reading those instructions.

On Claude Platform, this turns on who holds the Enterprise Frontier Safeguards (EFS) bucket. A company that needs to keep its prompts from a customer should hold the bucket itself. In a customer-held bucket, the prompts are encrypted as Sealed Safety Data, which the customer's team can't read, but the team can read Transcripts (readable copies of prompts and responses) and Safety Cases, which show part of that text. A bucket-holding customer who sends requests might also infer added text. Holding the bucket has a cost: a failure of the company's bucket or key affects every customer whose traffic uses them.